Someone who has never built a Zoom chatbot, or who prefers to learn through a tutorial series with step-by-step guidance, has a specific starting point among Zoom's official Team Chat samples. The selection guide in the Zoom plugin for Claude points such developers to chatbot-nodejs-quickstart, hosted at https://github.com/zoom/chatbot-nodejs-quickstart, which the plugin's overview table rates Beginner and labels "Start here".